**Q: How do I give a whole task a token budget in the Python Agent SDK?**

Use the `task_budget` field of `ClaudeAgentOptions`. Its type, `TaskBudget`, is an API-side task budget measured in tokens. It is a `TypedDict` with a single integer field, `total`, which holds the total token budget for the task. Pass it as a plain dict with that key rather than as a bare number:

```python
from claude_agent_sdk import ClaudeAgentOptions

options = ClaudeAgentOptions(task_budget={"total": 50000})
```

This example sets a total of 50,000 tokens for the task. It is a different setting from `budget_tokens`, which belongs to the `enabled` variant of `ThinkingConfig` and sets a token budget for extended thinking through the `thinking` option.